Marguerite, a retired local councillor, suspects that old news items and meeting notes naming her were part of the public web material used to train Claude. She wants to see what Anthropic holds about her and possibly have it removed.

Anthropic's Privacy Policy is the place to start, because it explains individuals' rights over their personal data, including with respect to training activities. Those rights include requesting a copy of her personal data, objecting to Anthropic's processing of it, and requesting that it be deleted. Anthropic says it makes every effort to respond to such requests. She should also know the caveats: the rights are limited, and the process Anthropic may need to follow to act on requests about its training dataset is complex. The Privacy Policy does not apply where Anthropic processes data on behalf of a commercial customer.